Every attempt by Samuel, a platform engineer at a game studio, to add Claude to a Slack channel from his script comes back as forbidden. His log shows only "403", which leaves the team guessing at the cause.

The beta Claude Tag endpoint Set Up Slack Channel (`POST /v1/organizations/claude_tag/slack_channels`) can return HTTP 403 with any of four error codes, given in the response body at `error.details.error_code`:

- `api_key_scope_missing`
- `claude_tag_writes_not_enabled`
- `compliance_configuration_restricted`
- `organization_level_scoped_api_key_required`

Because all four share one status, the status alone cannot tell them apart. Samuel should log the value of `error.details.error_code` with each failure and give each of the four codes its own branch, so that whoever investigates sees which refusal occurred. His handler also needs a catch-all, since the endpoint can return the Claude API's general HTTP errors too.